The first engineer at a young company is asked by the founder for an assistant that can help run the business, drawing on different kinds of expertise. A toy demo won't do; he wants a worked example built with production use in mind.

Recipe 01 of the Claude Agent SDK cookbook, in Anthropic's claude-cookbooks repository, matches the request closely. "The Chief of Staff Agent" builds a comprehensive AI Chief of Staff for a startup CEO, and it uses that scenario to showcase advanced SDK features for production environments. The notebook, `01_The_chief_of_staff_agent.ipynb`, demonstrates agent architectures with governance, compliance and specialized expertise. Its companion code is in `chief_of_staff_agent/`. Because each recipe in the foundations sequence builds on the one before, it follows recipe 00, The One-Liner Research Agent.